**I assumed the Claude Tunnels API was a stable, generally available API like any other, so I was going to call it with just my key and a version header. Is that right?**

Not quite. The Claude API's Tunnels API is in research preview, which has two practical consequences.

First, it requires a beta header on your requests:

```
anthropic-beta: mcp-tunnels-2026-06-22
```

Add that line alongside your key and version header, for example when calling `GET /v1/tunnels` to list tunnels.

Second, it may change without a deprecation period. You can't count on a phase in which old behavior is marked deprecated but keeps working, so plan for the possibility of adjusting your integration when the Tunnels API changes.